Someone setting up interactive PDF viewing and annotation with the PDF Viewer plugin from Anthropic's knowledge-work-plugins repository has no API key to obtain and no authentication step to complete. Neither is needed by the MCP server that the plugin runs locally through `npx`, which is named `@modelcontextprotocol/server-pdf`.